An architect stops a building energy simulation at the moment when Claude is paused for it. The history's last response contains a call to the `wait` tool that the firm's app was holding unanswered.

Ending an async tool call on the Claude API means sending a `failed` result, and the same message must answer every `tool_use` block in the last response that has no result yet. For a held wait call, the recommended answer is `A result arrived.`

```json
{
  "role": "user",
  "content": [
    {
      "type": "tool_result",
      "tool_use_id": "toolu_02",
      "content": "A result arrived."
    },
    {
      "type": "tool_result",
      "tool_use_id": "toolu_01",
      "content": "Job 3: This tool call was stopped before it finished. Its outcome is unknown.",
      "status": "failed"
    }
  ]
}
```

Here `toolu_02` is the wait call and `toolu_01` is the simulation. If the last response has a server tool call or an MCP connector call with no result, the separate rules for requests with server tools apply.